`user_message` is an event attribute in the `initial_events` list of `anthropic_beta_deployment`, the Anthropic Terraform provider resource that binds an agent to what it needs to run autonomously. Its `content` attribute is a list of content blocks for the user message. The schema gives those blocks three optional attributes: `document`, `image` and `text`.

```terraform
user_message = {
  content = [
    { text = { text = "Compile yesterday's orders into report.md." } },
  ]
}
```